Keeping topics apart while drawing on one memory is possible with channels: you might open one for invoices and another for meeting preparation, and both use the same memory. Alongside them sits a single main thread that remains in one place, letting you resume from the point where you stopped. This layout is how conversations work in Claude Duet, the invitation-based research preview of Claude for Pro, Max, and Ultra plans that you message the way you would message a person.